Working across several clients in Claude does not have to mean opening a separate conversation for each. One Claude marketplace plugin describes the feature this way: "Switch between clients in one conversation with the same role-based access." Role-based access here refers to permissions tied to the user's role, and those carry over unchanged as the client changes. That plugin is Intuit Accountant Suite.